**Comparing Requests in the 8am MyCase Plugin: What Depends on the Plan**

The 8am MyCase plugin connects Claude to MyCase, 8am's legal practice management software. Its marketplace listing gives two sets of example prompts, using sample case names, and the difference between them shows where the MyCase plan matters.

| | General examples | Advanced plan examples |
|---|---|---|
| Kind of request | Looking up and reading records | Adding and updating records |
| Topics covered | The week's calendar and upcoming deadlines; a catch-up on a case's status, recent notes, open tasks and billing; fee terms from a signed engagement letter | Logging hours for drafting a motion; changing a case's stage, adding a hearing and creating a task |

A general example reads: "What's on my calendar this week, and which of my cases have deadlines coming up?" An Advanced example reads: "Log 1.5 hours on the Johnson case today for drafting the motion to compel." The other Advanced example combines three steps in one request: it moves a case to Discovery, adds a hearing to the calendar and creates a task for a staff member.

The second column reflects a stated condition. On the Advanced MyCase plan, Claude can add and update records as well, for example by creating tasks, events, notes, time entries and expenses, or by sending a message to a client through the MyCase client portal.

A separate condition covers documents. Document text extraction and document content search depend on the firm's MyCase plan, and the listing names this among the plugin's limitations.